One game studio, two workloads: an agent on the Claude API writes flavor text for hundreds of inventory items each night, and once per release it migrates players' saved games to a new format. A dull item description costs little. A broken migration means days of repair. The developer wants a sensible starting setting for each job.

The effort parameter, which trades Claude's thoroughness against its token efficiency, covers both. For the nightly text, `medium` is often a favorable balance:

```
output_config: {effort: "medium"}
```

For the migration, correctness matters more than cost, which is the case that `max` is meant for:

```
output_config: {effort: "max"}
```

Since `medium` is often the favorable choice and not always, the studio reviews a sample of item text before settling on it. The developer also verifies that the Claude model in use supports the parameter.